A freight company's dispatch bot must call a shipment-lookup function before it answers a driver. The developer long ago configured each request so that the model has no choice and has to make the call. After moving the bot to Claude Sonnet 5.6 (`claude-sonnet-5-6`), those dispatch requests fail with a 400 error.

That configuration is called forced tool use: the request obliges the model to call a tool instead of letting it decide. Forced tool use is one of the settings that can return a 400 error on Claude Sonnet 5.6. Tools themselves remain in scope, since agentic tool use is among the typical uses of Claude Sonnet 5.6. The forcing setting is the suspect.

The developer should find where the code compels the call and check it against "Request requirements" in the Claude Sonnet 5.6 migration guide, which also covers prefill and sampling parameters: https://platform.claude.com/docs/en/models/sonnet-5-6/migration-guide#request-requirements.